**`.mcp.json` and issue trackers in Claude Code**

`.mcp.json` is the configuration file through which an issue tracker is connected to Claude Code via MCP. The configuration is done one time. With the tracker connected, Claude Code can work an issue end to end: it reads the ticket, implements the fix and validates it. All three steps happen in a single conversation, so there is no need to switch tools. The MCP connection is a prerequisite for this workflow.